Choosing a background that fits an app's look is handled by a short mapping in the prompt guide from Anthropic's AWS re:Invent 2025 demo. A Minimal design calls for subtle gradients and breathing effects, while Nature/Organic work uses particle effects and flowing shapes. Circuit patterns, data streams and matrix effects suit Tech/Cyber, and Retro/Gaming takes animated grids, scan lines and neon glows. Claude receives this mapping through the `<use_creative_backgrounds>` block of `prompts/FRONTEND_AESTHETICS_GUIDE.md`, in the archived repository `anthropics/riv2025-long-horizon-coding-agent-demo`.